**Am I right that Claude Tag can do recurring jobs in Slack without someone mentioning it each time?**

Yes. Claude Tag, Anthropic's product for tagging @Claude in Slack, accepts standing instructions. A standing instruction is set once, and from then on @Claude works under it without needing a mention, now or in the future. Anthropic gives several examples: Claude can watch a channel, run a weekly digest or other routines, flag anything urgent, or page the right person. A team that wants a digest every week therefore gives the instruction a single time instead of typing @Claude again each week.